**TypeScript `query` with `stream_event` messages**

`query` from `@anthropic-ai/claude-agent-sdk` is iterated with `for await`. When `includePartialMessages: true` is in its options, the Claude Agent SDK also yields messages whose `type` is `"stream_event"`, each wrapping a raw API event. This TypeScript program allows the `Bash` and `Read` tools and writes every `text_delta` from a `content_block_delta` event to standard output.

```typescript
import { query } from "@anthropic-ai/claude-agent-sdk";

for await (const message of query({
  prompt: "List the files in my project",
  options: {
    includePartialMessages: true,
    allowedTools: ["Bash", "Read"]
  }
})) {
  if (message.type === "stream_event") {
    const event = message.event;
    if (event.type === "content_block_delta") {
      if (event.delta.type === "text_delta") {
        process.stdout.write(event.delta.text);
      }
    }
  }
}
```